After a successful sign-out through the Claude Enterprise Admin API, the 200 response contains the member with the same role and fields as before:

```json
{
  "type": "user",
  "id": "user_01AbCdEfGhIjKlMnOpQrSt",
  "email": "jane@example.com",
  "name": "Jane Smith",
  "role": "user",
  "added_at": "2026-06-12T09:14:03Z"
}
```

Getting there requires no request body, only the member `id` obtained by listing members with `GET /v1/organizations/users`. Because the endpoint is in beta, the Python SDK call sits under `client.beta`:

```python
client = anthropic.Anthropic()

client.beta.organization.users.sign_out("user_01AbCdEfGhIjKlMnOpQrSt")
```